`inline` mode registers signing keys directly on an Anthropic federation issuer for Claude API Workload Identity Federation. It suits a SPIRE OIDC Discovery Provider that the public internet cannot reach. Download the JSON Web Key Set (JWKS) yourself:

```bash
curl https://oidc-discovery.prod.example.com/keys
```

Copy the contents of the returned `keys` array into `"jwks": {"type": "inline", "keys": [...]}` when registering the issuer. In this mode `issuer_url` is only compared with the `iss` claim of the JWT-SVID, the workload's signed SPIFFE token; Anthropic never tries to contact it.